Refusing to share a location or calendar with Claude for Android does not shut off the rest of the app; other capabilities remain usable. The request arrives only at the moment a particular feature needs access, together with the reason for asking. A person who wants to approve a single action chooses Allow once, someone who wants to grant ongoing access chooses Always allow, and someone who wants to decline chooses Don't allow.